"Signal" and "noise" are defined by example in the Field monitor prompt for Claude Managed Agents. Signal is a blog post that says "we shipped this in prod and here's what broke". Noise is a paper that restates a known result with a new benchmark. The prompt places this contrast after its five numbered steps and introduces it by telling the agent to be ruthless about signal.